**Common causes of `AWS default-chain credential resolve timed out`**

Claude Code's `AWS default-chain credential resolve timed out` error, raised when the AWS default credential provider chain gives no credentials within the default 60 seconds, has two common causes. One is a `credential_process` command in your AWS profile that waits for input it can't receive. The other is a container or VM whose instance metadata service (IMDS) never answers the chain's probe. Both leave the chain hanging rather than failing outright.